Connor cloned a repository that ships a `.vscode/mcp.json` file listing the team's tool connections, and he has a few personal ones in his VS Code profile's `mcp.json` file. He assumed Claude would use them straight away, yet it can't reach any of those tools.

Those files define Model Context Protocol (MCP) servers, which give access to external tools, databases, and APIs. To use them with Claude in the Claude Code VS Code extension, he has to add them in the extension's `/mcp` dialog as well.

For each server, Connor types `/mcp` in the prompt box, clicks **Add server**, and enters a name. He picks the stdio transport for a local command or HTTP for a URL, selects a scope, and clicks **Add server**. In a new conversation, `/mcp` should then show the server as **Connected**.